**Shrinking one routine and retiring another**

After her clinic-scheduling app moved to a new host, Yuki has two leftovers in the shared repository. The routine `legacy-context` describes the old system and is occasionally useful. The routine `deploy` targets servers that no longer exist. She doesn't own either file.

Both are Claude Code skills, and one `skillOverrides` block in her settings handles them with no edits to their `SKILL.md` files:

```json
{
  "skillOverrides": {
    "legacy-context": "name-only",
    "deploy": "off"
  }
}
```

The first entry collapses `legacy-context` to its name: Claude sees the name without the description, and the skill stays in the `/` menu. The second turns `deploy` off entirely, hiding it from Claude and from the menu. Any skill that Yuki doesn't list is treated as `"on"`.